**Q: What does "applied as managed policy" mean for a Claude Desktop on 3P key?**

It describes one of the two ways that a Claude Desktop on third-party (3P) key reaches a Code session. Claude Desktop supplies keys such as the sandbox's folder and network limits as policy, and Claude Code's own managed settings can replace that policy. "Always applied" keys, such as the inference provider, go directly to the Claude Code process instead.

The limits on shell commands have further conditions. They depend on where the sandbox runs (shell commands are unsandboxed on Windows devices, for example) and on what runs outside it, namely hooks, local MCP servers, and mods. The sandbox can also hide saved logins.